Google Cloud offers Claude models in Anthropic managed and Google managed forms, and both support clearing tool uses and thinking from a conversation, in beta. The same beta support exists on Microsoft Foundry, Claude Platform on AWS, Amazon Bedrock including bedrock-runtime, and the Claude API. Those clearing edits are applied in real time, and the feature is zero data retention (ZDR) eligible, with restrictions for Covered Models. The feature is called context editing.